A graduate student in ecology has Claude load bird count data into Python variables in one request, and he wants those variables to exist when the next request arrives. He is on code execution tool version `code_execution_20250825` and asks which version offers this.

In the Claude beta Messages API, version `code_execution_20260120` of the code execution tool adds REPL state persistence to version `code_execution_20250825`. Its `tools` entry has the type `BetaCodeExecutionTool20260120`. REPL state persistence means that the Python interpreter's state, such as variable bindings, carries over from one request to another.

Two conditions matter for his project. The feature applies with programmatic tool calling, and the state persists across requests that reuse the container. He therefore needs the newer version, programmatic tool calling, and follow-up requests that use the same container. Anthropic's code execution tool guide covers what each version adds.